`claude-opus-5-6` is the model ID of Claude Opus 5.6. It identifies the model on the Claude API, Claude Platform on AWS, Microsoft Foundry, and both forms of Claude Models on Google Cloud (Anthropic managed and Google managed). The ID is fixed: it carries no date suffix, and no separate alias exists for it. On Microsoft Foundry, requests send the name of a Claude Opus 5.6 deployment as the model ID.